**Claude API agent, several tool calls, several turns. Can the reasoning carry over, or does it start from zero each time?**

It can carry over. With thinking, the work Claude does before it answers, an agent can reason between tool calls and keep that reasoning from one turn to the next. For a working case, read Anthropic's example "Build an agent that thinks across tool calls", which builds a small inventory agent that does both.

Your code has a part in this. Responses contain thinking blocks, and during a tool loop you must store them and send them back. In other turns, sending them back is recommended, because the models that keep earlier blocks use that reasoning. If you switch models, send the blocks unchanged; the API drops any block the model can't read and doesn't bill it.